**Q: With the computer toolset in the Claude beta Messages API, I figured the pattern was to move the pointer onto a button first and then click. Isn't that what `mouse_move` is meant for?**

No. `mouse_move` does move the cursor to a specified (x, y) pixel coordinate, but its description restricts its purpose: "Use this ONLY to hover without clicking; otherwise use a click action directly."

Clicking doesn't need a preparatory move, because click actions such as `left_click`, `middle_click` and `right_click` take their own `coordinate` and click at that pixel. `mouse_move`, whose input type is `BetaComputerMouseMoveInput`, is for the case where the cursor should rest over a spot and no button is pressed.